**Who holds the conversation history decides whether there is migration work**

Before auditing an application for edits that invalidate Claude's earlier reasoning, find out which component manages the transcript. If it is Claude Code, claude.ai or Claude Managed Agents, there is nothing to change. The same is true of the Claude Agent SDK as long as your code hands it an unchanging system prompt. In any of these cases a preserved-thinking migration, which keeps replayed `thinking` blocks matching their conversation on models such as Claude Fable 5.1 and Claude Haiku 5.5, can be skipped.